**Q: I always figured any Claude model in Foundry runs on Azure's own servers. That's true for `claude-opus-5-6` too, right?**

That assumption doesn't hold for this model. Claude in Microsoft Foundry has two hosting options, Hosted on Azure and Hosted on Anthropic, which describe whose infrastructure inference runs on. Claude Opus 5.6 (`claude-opus-5-6`) is hosted on Anthropic only. It also has a data retention requirement, which you should check before you deploy it. If what you need is Azure hosting, or a US Data Zone deployment (available only for deployments hosted on Azure), Claude Opus 5.6 won't fit, and you should choose a Claude model that is hosted on Azure instead.